Custom skills are skills that a user or an organization creates so that Claude can handle specialized workflows and domain-specific tasks. Each is a folder of instructions, scripts, and resources. A custom skill can apply brand style guidelines to documents and presentations, generate communications from company email templates, structure meeting notes in company formats, create tasks in JIRA, Asana, or Linear following team conventions, execute company-specific data analysis, or automate personal workflows.